A committee chair is tired of deal papers that list dangers in no order and end without saying yes or no. The last two sections of the format in the ic-memo skill, from Anthropic's `anthropics/financial-services` repository, address both complaints about an investment committee memo.

Section VIII, Risk Factors, is 1 page. It ranks key risks by severity and likelihood, gives mitigants for each risk, and flags deal-breaker risks if there are any. Section IX, Recommendation, then makes a clear call from three options: Proceed, Pass or Conditional proceed. It also lists key conditions or next steps.

The chair would thus see an ordered risk list followed by one of three named outcomes. The repository's README describes such memos as drafts staged for human sign-off.